**Does deleting a memory remove its history on the Claude API?**

Deleting a memory from a Claude API memory store (beta) leaves the record of its changes behind. The reason is ownership: each recorded change, called a memory version, belongs to the store. Unless the store itself is deleted, a version is kept for a minimum span after it was written, and that span is known as the version retention period. The period is a lower bound, since a version is retained for at least that long.